**One change kept missing the cache on the following request**

Most mid-conversation changes settled after one request when Anthropic tested Claude Fable 5.1, Claude Opus 5.5, Claude Sonnet 5.5, and Claude Haiku 5.5 on October 20, 2026. Following a mid-conversation system message, a top-level effort change, or 25 tokens appended to the system prompt, the next Messages API request read the new prefix from the prompt cache. The case that wrote the whole prompt another time was a new status line at the front of the system prompt.